A systems administrator runs a document server on Windows and worries that a crafted address, perhaps encoded several times over, could climb out of the intended folder.

Agent requests reach his server through the Claude Tag Custom Gateway sample (GitHub repository anthropics/claude-tag-wif-gateway-sample). Before building the upstream URL, the gateway decodes each proxied path segment, checks it for traversal, including multiply encoded forms, and re-encodes it to one unambiguous encoding.

The check is deliberately conservative. It also rejects every character that some class of upstream server is known to rewrite back into a traversal sequence. One of these is ":", which Windows/IIS-style servers strip along with the rest of an NTFS alternate data stream suffix. The code is sample code, meant to be reviewed against his own security requirements before any production use.